Orphaned agents piling up, and create latency paid on each request for no benefit, point to one error in a Claude Managed Agents integration: setup work placed at the top of the hot path. An agent is a persisted object meant to be reused across runs. The fix is to move `agents.create()` into a setup step that executes once, save the ID it returns, and reuse that `agent_id` whenever a new session starts.

```
once:       agents.create()     store agent_id
every run:  sessions.create()   reuse agent_id
```